**Decision guide: is a failed Claude in Microsoft Foundry call about identity or about the deployment?**

For an application that calls Claude in Microsoft Foundry with Microsoft Entra ID access tokens, the error text indicates whether to look at the caller's identity or at the deployment being named.

**Look at identity when the error is 401 or 403.**

- Did calls succeed earlier and then start returning `401 Unauthorized`? An Entra ID token typically lasts 1 hour, so check that the one being sent is valid and has not expired.
- Is the response `403 Forbidden`? The Azure account may lack permissions. Confirm that it has a suitable Azure role-based access control (RBAC) role, for example **Cognitive Services User** or **Foundry User**.

**Look at the deployment when the error names a model or deployment.** Requests to Foundry identify a deployment by name in the `model` parameter, written `Model` in the C# and Go SDKs. The name defaults to the model ID, for example `claude-opus-5-6`, unless a custom one was chosen.

- For `Model not found` or `Deployment not found`, verify three things: you deployed the model, the parameter holds the deployment name, and your Azure region offers that model or deployment.
- For `Invalid model parameter`, put the deployment name in the parameter, then use the Foundry portal to confirm that the deployment exists and has a correct configuration.

**Use logs when the cause remains unclear.** Azure's logging services are configured in your Azure subscription, and Azure Log Analytics can query request/response logs. Enabling logging grants neither Microsoft nor Anthropic access to your content beyond what is necessary for billing and service operation.